**Q: Is `default_config` where I see the resolved defaults for a Bedrock agent's memory toolset in Anthropic's Terraform provider?**

It is. The `anthropic_beta_bedrock_agent` data source in the Anthropic Terraform provider (public beta) reads a Managed Agents agent on Amazon Bedrock, and its `tools.memory_toolset_20261030.default_config` attribute is the resolved default configuration for agent tools. It contains two read-only attributes: `enabled`, a Boolean, and `permission_policy`, the permission policy for tool execution. Entries in the neighboring `configs` list have those same two attributes plus a `name` and a `type` that identify a memory tool, whereas `default_config` has neither of those.